More than 90% of usage was something other than software development, and the bulk of it was everyday knowledge work. That was Anthropic's finding, reported on July 7, 2026, after it examined how people use Claude Cowork, its product for delegating tasks to Claude. Anthropic set the figure against the fact that AI agents made their name writing code.